Internal use and customer-facing use of Claude are kept apart when a business offers Enterprise Frontier Safeguards (EFS) to its own customers (end customers). The split doesn't have to go further by offering type, because promptable and non-promptable offerings may sit together. Outside Amazon Bedrock and Claude Models on Google Cloud (Google managed), where a separate account or project fills this role, all end customers are served from an external organization distinct from the internal one.